Someone raising a workspace's requests per minute for Claude Opus 5.5 changes the limit for Claude Opus 5.6 too, when the entry's `models` list contains both `claude-opus-5-5` and `claude-opus-5-6`. The update has this reach because it targets a `rate_limit_id`, which names a whole rate limit group and not one model. Checking `models` on the entry before calling `POST /v1/organizations/workspaces/{workspace_id}/rate_limits/{rate_limit_id}` shows the full scope. That Rate Limits API endpoint uses Admin API credentials and isn't offered on Claude Platform on AWS.